# Pre-release checklist for a PHP application that calls the Claude API

Go through these items before shipping code that uses the Anthropic PHP SDK.

**1. Imports come from the right namespace.** Status classes live in `Anthropic\Core\Exceptions`. For client-side statuses they are `BadRequestException` (400), `AuthenticationException` (401), `PermissionDeniedException` (403), `NotFoundException` (404), `ConflictException` (409), `ContentTooLargeException` (413), `UnprocessableEntityException` (422) and `RateLimitException` (429). For server-side statuses they are `GatewayTimeoutException` (504), `OverloadedException` (529) and `InternalServerException` (any 5xx). An error code, which names one specific cause of an error, gets a class outside that namespace, for instance `Anthropic\EnforcedSpendLimitReachedException`.

**2. Narrow catches precede broad ones.** A class also catches its subclasses.

```php
try {
    // Claude API call
} catch (\Anthropic\EnforcedSpendLimitReachedException $e) {
    // monthly spend cap reached
} catch (\Anthropic\Core\Exceptions\RateLimitException $e) {
    // other 429 responses
} catch (\Anthropic\Core\Exceptions\APIStatusException $e) {
    // remaining error responses
} catch (\Anthropic\Core\Exceptions\APIConnectionException $e) {
    // no response arrived
}
```

With the first two blocks swapped, `RateLimitException` would take the spend-cap error.

**3. The broad classes are understood.** `APIStatusException` handles every error response and also an error event sent inside a stream. Compare its `status` for a status without a class, such as 402. `APIConnectionException` handles a client timeout or a connection failure before a response arrives. `APIException` handles all of these, but a dropped stream is outside its reach.

**4. Dropped streams have their own handling.** When the connection drops in mid-stream, you get the HTTP client's own exception or nothing at all. A connection reset under Guzzle 7 raises PHP's `\RuntimeException`.

**5. Stream completion is verified.** A server that closes the connection in mid-stream ends the stream without any error. Treat the output as complete only if a `message_stop` event arrived.